# Pull request: replace thinking-block stripping with a per-request view (Python)

**Context.** Our Python harness for the Claude API replays `thinking` blocks (preserved thinking) and routes some turns to Claude Sonnet 5. The history contains mid-conversation `role: "system"` messages.

**Removed**

```python
for m in history:
    if m["role"] == "assistant":
        m["content"] = [b for b in m["content"] if b["type"] != "thinking"]
```

This loop ran at every switch and mutated the stored history. The reasoning was permanently lost, so the producing model had none of it on return. `prefix_diff.py`, which compares consecutive requests, shows such blocks as removed, and as `predecessor_missing` when they come out of the middle. The loop was also unnecessary, since the API leaves out whatever the current model cannot read.

**Added**

```python
def messages_for(history, accepts_system_messages):
    if accepts_system_messages:
        return history
    return [m for m in history if m["role"] != "system"]
```

Every model now receives the same `messages` with thinking blocks intact, apart from one permitted difference. Claude Sonnet 5 is not listed on the Mid-conversation system messages page, so it doesn't accept these messages or the `tool_addition`, `tool_removal` and `clear_at` features that go with them. The function builds a new list for its request and never touches `history`. A model that accepts system messages gets the complete history again.

**Also in this change.** The request builder copies instructions and tools that are still in force into Sonnet 5's top-level `system` and `tools`, because the omitted messages no longer deliver them.

**Reviewer note.** `prefix_diff.py` can flag the request pairs around these switches. Where the omitted system messages are the only difference, the flag is not a finding and needs no fix.